**I remember the flood of results from our static analysis rollout. Am I right that a model scan of old code gives a shorter list, with more of it real?**

Yes, that matches what Anthropic reports in "Preparing your security program for AI-accelerated offense." A well-structured model scan of older code typically produces fewer findings than a rollout of static application security testing (SAST), but a higher share of those findings are real. Note the conditions: the claim covers scans that are well structured, and it describes the typical result. Anthropic draws a planning consequence from it, which is to budget for remediation and set aside engineering time to fix the bugs that the scan finds.